**Comparing two Descript editing components, and repeating an edit in bulk**

The Descript plugin for Claude, a video and podcast editor directed from Claude, includes two components that take a raw recording to a finished piece. According to the plugin's Claude marketplace listing, they share some cleanup steps and differ in what they start from and what they add.

| | edit-podcast-recording | edit-talking-head-video |
|---|---|---|
| Input | A raw podcast or interview | A raw talking-head recording, like a vlog, tutorial, or course lesson |
| Output | A finished episode | A finished video |
| Removes | Filler words, retakes, and pre-show chatter | Retakes and filler words |
| Adds | The user's intro, outro, or music | Layouts, lower-thirds, and b-roll |
| Also | Speaker cuts for video shows | Tighter pacing |

Filler words and retakes are removed in both cases. Pre-show chatter is named in the description of edit-podcast-recording, while pacing is named in the description of edit-talking-head-video. B-roll means supplementary footage shown alongside the main shot, and a lower-third is a text graphic placed low in the frame.

A third component, batch-edit-recordings, addresses quantity. It applies a single edit across many recordings, and the listing's examples are cleaning up every episode in a folder and making vertical versions of a series. The order of work is stated as well: batch-edit-recordings tries the edit on the first recording as a test, then runs the remaining recordings and reports links.